The agentic cases check in Claude Platform's eval health checklist names three details that give away a diagnose-or-fix task: the relevant log line, the name of the failing test, and the file. When a case's prompt already includes one of them, the investigation has been handed to the agent. The resulting score shows whether the model can read a hint, and it says little about whether the model could have found that hint unaided.